**Restricting a model to certain upstreams**

To keep a model on some of a Claude apps gateway's upstreams and off the rest, you can work from either side. From the upstream's side, add a `models` list, and the gateway tries that upstream for those models only; the list is mandatory on a `mantle` upstream. From the model's side, an `id` that isn't a built-in Claude model goes only to upstreams named in its `upstream_model:` map. Together these are model-scoped routing.